**An error halted the agent, so is the vendor payment off?**

A property management app lets its Claude Managed Agents agent pay contractors. In a session with async tools (beta, select models), an error appears while a payment call is in progress, and the developer's handler is about to mark the payment as canceled.

That label isn't justified. With async tools, the agent calls tools through short scripts that Anthropic's servers run. A **stop** halts the agent and usually leaves those scripts open. The budget, a refusal, and many errors all cause a stop. A script is open until the server ends it, or until its code has completed and all its calls have results.

A halted agent therefore doesn't show that the payment call ended. Safe use of async tools matters most for tools that take a risky step, such as a payment or a deploy.